**Q: NBIM's Claude rollout: which partners, which products, what target?**

Norwegian Bank Investment Management (NBIM), manager of Norway's sovereign wealth fund, partnered with Anthropic and AWS to deploy Claude across its entire organization. On the product side, the implementation uses Claude for Enterprise alongside custom API integrations. The work it covers runs from investment analysis to administrative tasks. As for the target, NBIM set out to achieve 20% efficiency gains across all operations, a goal that Anthropic's financial services guide to building autonomous AI agents describes as ambitious. The guide characterizes the whole effort as a comprehensive AI transformation program.